The Claude GitHub App is not required by the Claude Security GitHub Action, which needs no GitHub App at all. Anthropic advises installing the App only for another Claude feature. The risk arises with the permission `id-token: write`: a step outside the scan's sandbox can then get the App's token, and that token can write to the repository.